**Q: Before paying for another full run, can last month's results file tell me if the cases in my Claude API eval are pitched at the right difficulty?**

Yes. Look at the spread of the scores, which shows the eval's difficulty headroom: how much room is left for one variant to beat another. Both ends of the range are warning signs. If the baseline already scores roughly 95% or higher, the eval cannot discriminate at the top, so strong variants look alike. If everything scores about 0%, do not conclude that the task is beyond reach. That pattern comes from a bug in the cases or in the grader (the part that decides pass or fail) more often than from a genuinely impossible task.